**Quick inventory, please: what can I measure or cap on Anthropic managed Claude in Google Cloud?**

Claude Models on Google Cloud (Anthropic managed) gives you five tools:

- **Usage and Cost Analytics API (beta)** is available for reporting.
- **Usage and Cost API (legacy)** is available in part. Only its usage endpoint is offered.
- **Rate Limits API** lets code read your limits.
- **Spend limits** exist at the organization and workspace levels, in the Claude Console.
- **User profiles** support end-customer attribution.

For the API calls, use the base URL without the workspace for the usage, cost, and rate limit endpoints. The usage and cost calls are allowed by `roles/claude.admin` and by neither of the other two predefined IAM roles.